Merging several sub-agent answers into one string works when each part is labeled with its quarter. For a file named `FY23_Q4_Consolidated_Financial_Statements.pdf`, taking the last path segment and then its second underscore-separated piece yields `Q4`. In Python, with `info[1]` holding the PDF path:

```python
info[1].split("/")[-1].split("_")[1]
```

That value becomes the `quarter` attribute of an XML wrapper, as in `<info quarter="Q4">...</info>`, placed around the text that Claude Haiku 5.5 extracted. "Using Haiku as a sub-agent", a Claude Cookbook recipe dated March 13, 2024, uses these `info` tags to combine its results.